`/maker-setup` is the command provided by CWC Makers, a plugin in the Claude marketplace for onboarding the Code-with-Claude Makers Cardputer.

```
/maker-setup
```

Running it carries out three tasks for a freshly plugged-in M5Stack Cardputer-Adv. It clones the build-with-claude repo, it flashes UIFlow firmware, and it installs the Claude Buddy app bundle onto the device.